**Our gateway used to see both an API key and a bearer token from the Anthropic SDK. After upgrading, only one arrives. Is that a bug?**

It is intended behavior. The Claude API SDK major versions that use API version `2026-10-21`, including C# v13, Go v2 and Java v3, put an API key and an authentication token in the same header. A client therefore holds exactly one credential.

What you remember was true of the previous majors: when a C# v12, Go v1 or Java v2 client had both a key and a token, it sent the two together, each in a header of its own. After the upgrade, decide which credential each client should use and configure only that one.